**Re-grading existing variants in place**

Re-grading in place is the step in `/claude-api hillclimb` that follows the addition of a new metric partway through the loop. The updated grader is applied to the variants of the Claude-powered app that already exist, so older and newer variants all carry the metric. Its purpose is an apples-to-apples comparison, and it has to happen before any recommendation is made.